**In one Claude API request, can the system prompt be cached for 5 minutes and the conversation after it for an hour?**

No, that order is backwards. When a request mixes cache lifetimes (TTLs), the longer ones have to come first: each 1-hour entry must appear ahead of any 5-minute entry. A 5-minute explicit `cache_control` marker on the system prompt followed by a 1-hour automatic entry, set through the top-level `cache_control` field, violates that rule.

Flipping it is allowed. This JSON request fragment has a 1-hour marker on the system prompt and an automatic tail at the 5-minute default:

```json
{
  "cache_control": {"type": "ephemeral"},
  "system": [
    {"type": "text", "text": "<large shared prompt>", "cache_control": {"type": "ephemeral", "ttl": "1h"}}
  ]
}
```

If the conversation really needs an hour, give both the marker and the top-level field `ttl: "1h"`.